With her tunnel address copied, a research-lab technician pastes it into her Slack app's settings and clicks save. Slack answers "Your URL didn't respond" and refuses to keep it. She had planned to launch the server afterward.

The order has to be reversed. Saving the Request URL on the Event Subscriptions page triggers an immediate `url_verification` POST from Slack to that address. If nothing is listening on the tunnel, the error appears and the URL won't save.

For the Slack × Claude Managed Agents bridge in `managed-agents/slack` of Anthropic's claude-quickstarts repository, she starts the bridge first:

```bash
bun run dev
```

Only then does she paste the URL into Event Subscriptions, so that the verification request finds a running server.